The configuration labeled `opus · high · cold (baseline)` is the starting point in the Claude Cookbook notebook "Cost Optimization on the Claude API," published August 9, 2026. It ran an insurance-claims agent on Opus at high effort with no prompt caching, which is what "cold" means in the label. In the notebook's saved run it passed all 10 eval claims, made 36 requests, and cost $0.2906 per task. Scaled up, that equals $2,906 per 10,000 tasks.